**Changing your instructions by asking Claude**

From Claude Desktop 20.10192.0 on third-party (3P), a user in the middle of a chat or task can ask Claude to update the **Instructions for Claude** text. A card displays the proposed edit, and the app stores it only after a click on **Apply**. HIPAA-ready organizations on the Enterprise Admin Console are excluded. Administrators who don't want the capability can switch it off by listing `mcp__cowork__propose_setting_change` in the `disabledBuiltinTools` configuration key.